# Walkthrough: one batch action, from response to cache breakpoint

Suppose Claude Opus 5.5 is looking for a file name far down a sidebar, using the `computer_toolset_20260801` toolset on the Claude API. A batch action is a turn in which Claude issues several member calls at once. Its response might contain these two blocks.

```json
{
  "type": "tool_use",
  "id": "toolu_01Yc5h8UmZ2xNv4qA7bP9fRd",
  "name": "scroll",
  "toolset_name": "computer",
  "input": {
    "coordinate": [500, 400],
    "scroll_direction": "down",
    "scroll_amount": 3
  }
}
```

```json
{
  "type": "tool_use",
  "id": "toolu_01Kf7k2WpB4zQx6sC9dR3hTf",
  "name": "zoom",
  "toolset_name": "computer",
  "input": { "region": [100, 200, 400, 350] }
}
```

The first block asks your application to scroll down by three wheel clicks at position 500, 400. The second asks for a full-resolution capture of the rectangle whose top-left corner is 100, 200 and whose bottom-right corner is 400, 350. Both use the pixel space of your full screenshots, and later coordinates stay in that space even after the zoomed image comes back.

**Caching around the batch.** Your application answers each call with a `tool_result` block. A prompt caching breakpoint may be attached to any `tool_use` or `tool_result` block of the batch, but it takes effect at the end of the batch, whichever block carries it. Marking the scroll result therefore doesn't cut the cached portion between the scroll and the zoom. The toolset definition has its own breakpoint option, the `cache_control` parameter, which is allowed on the toolset entry only.

**If batches don't fit your loop.** Some loops handle a single action and then call the API again. For those, put `disable_parallel_tool_use` in `tool_choice` with the value `true`. Claude is then limited to at most one member `tool_use` block per turn, so the scroll and the zoom couldn't arrive together.